**URL images fail while base64 and `file_id` images succeed**

If Messages API calls break only when an image or PDF is referenced by URL, and message batch entries with such files come back `errored`, an admin may have switched off **Allow images and PDFs by URL** in the Claude Console. That control is offered only on Claude Platform on AWS, Claude Models on Google Cloud (Anthropic managed), and the Claude API. Embedding the file as base64 or referencing a Files API `file_id` still works. The error code that confirms this cause on a Messages API request is `organization_media_urls_disabled`.